**Cheat sheet for memory sync collisions**

Question: Need the full outcome list. Self-hosted Claude Managed Agents, store attached `access: "read_write"`, same memory touched on both ends.

Answer: The worker, the process on your host that syncs memory stores with the sandbox, settles it at its next sync. There are three cases in this beta feature:

| Store | Sandbox file | Outcome |
| --- | --- | --- |
| Changed | Changed | The store's version overwrites the file |
| Changed | Deleted | The store's version is written back to the sandbox |
| Deleted | Changed | The memory is created again from the file |

A changed version in the store always prevails. The sandbox prevails only when the store side was a deletion. In the first two cases the agent isn't told of its loss; a warning in the worker's log is the only sign.